Having saved Workload Identity Federation settings as `configs/production.json` under the Claude SDK's configuration directory, a developer needs a name to select them by. The file name supplies it: the profile is `production`. Running `ant profile activate production` with the `ant` CLI writes that choice into `active_config`, a one-line file in the same configuration directory. Alternatively, the name can be placed in an environment variable that is checked ahead of that file, `ANTHROPIC_PROFILE`.